**Anthropic can't reach our OAuth authorization server from outside. Before I brief the Owner on adding our MCP tunnel connector, what decides the procedure?**

Two things decide it: whether the authorization server has a route on the tunnel, and whether split metadata is published. This applies to a Claude Enterprise MCP tunnel when the authorization server is inside your network or its source-IP allowlist blocks Anthropic. If it has no route, set up OAuth sign-in instead of following the standard add-connector steps. If it has a route but no split metadata, set the **Tunnel OAuth configuration** instead. With both a route and split metadata, the standard steps apply once `authorization_servers` in the MCP server's `/.well-known/oauth-protected-resource` lists that route's hostname.